**Q: I hardcoded 745 tokens as the overhead for `text_editor_20250728` in our estimator. Same tool version everywhere, so one constant is fine, right?**

One constant won't do, because the overhead of Claude's text editor tool depends on the model generation even when the tool version is identical. `text_editor_20250728` adds 745 input tokens on Claude 4.6 and earlier models, such as Claude Sonnet 4.6. It adds 974 input tokens on Claude 4.7 and later models, such as Claude Opus 4.7, and on Claude Mythos Preview. Your constant undercounts those by 229 tokens per request.

Beyond that overhead, the text editor tool is priced like other tools: you pay the standard input and output token rates of whichever Claude model you call.